**Two places Claude runs, one place to paste**

A solo developer sells a podcast show-notes generator whose backend sends requests to Claude Opus 5.6 through the Claude API. She also writes that backend with Claude Code in her terminal. After collecting Anthropic's suggested prompt texts for Claude Opus 5.6, such as the one asking for a plan before tool calls, she wonders whether to copy them into her terminal setup too.

She doesn't need to. The Claude Opus 5.6 prompting patterns are written for applications that call the API directly, where the developer assembles the system prompt and request parameters. Her show-notes backend is such an application, so a pattern belongs there when she sees the behavior it addresses. Claude Code builds its own requests and prompts, which means the sample texts don't have to be added to Claude Code itself.